Students using a physics homework coach can ask for deeper reasoning. The app, on the Messages API with Claude Opus 5.5, responds by appending a `role: "system"` message with empty content that only sets the effort level. It does this right after Claude's reply without trouble, until a teacher's note is appended beside it and a 400 error appears.

An effort-only message renders nothing at its position, so it may come first or follow any turn, as long as it goes after everything already sent. Consecutive `system` messages are judged together, however. Once one carries content, the whole group must follow a `user` turn (or an `assistant` turn ending in a server tool result) and precede an `assistant` turn or end the array.

```text
assistant reply, system (effort)                   -> valid
assistant reply, system (effort), system (text)    -> 400
user, system (effort), system (text)               -> valid
```